**I'm new to this and trying to picture the early part of a purchase. Which tools in Shop by Razorpay find products, and which ones deal with the cart?**

Seven of the 14 tools in Shop by Razorpay, Razorpay's Claude marketplace listing for shopping with Indian brands, belong to these two stages. Product discovery has two: `search_products` and `get_product_details`. The cart has five: `add_to_cart`, `update_cart_item`, `remove_from_cart`, `view_cart` and `clear_cart`. By their names, the discovery pair searches for products and retrieves the details of one, while the cart group puts an item in, changes it, takes it out, shows the cart's contents and empties the cart.